The lead engineer of a freight-tracking startup wants to run Claude agents on the company's own machines and has spent a morning looking for a way to download the software. He wonders whom to ask.

Access to self-hosted Claude Managed Agents, the version of Claude Managed Agents whose server you run yourself, is requested through your Anthropic account team. The same request route applies to the download of the release archive, the `.tar.gz` file that holds the software. His next step is a message to that team.

If he belongs to a Claude Console organization that already has access, the path is shorter. He signs in to the Claude Console at https://platform.claude.com, switches to that organization, and reloads the self-hosted quickstart page.